**Q: I wrote a "review mode" style for Claude Code, edited the file, and nothing changed in my terminal session. Also, how do I share it with the team?**

Restart Claude Code. Output styles are read at startup in the terminal, so a restart is needed after you add or edit one. An output style is a set of instructions that adjusts how Claude works, and each Markdown file in `.claude/output-styles/` defines one. To share a style such as your review mode with everyone on the project, commit the Markdown file in the project's `.claude/output-styles/` directory. Teammates who have a terminal session open when the file arrives need to restart too.